**Automatically import earlier third-party sessions** is the Enterprise Admin Console switch that turns automatic import on or off for Claude Desktop. Automatic import copies users' earlier work on the device so it appears under the organization. To change it, an admin opens **Organization settings > Desktop 3P > Capabilities**, finds the switch under **Claude.ai data import**, clicks it, and then clicks **Save changes**.